After a busy wedding season, an event-catering company holds eighty long planning conversations from its menu assistant on Claude Managed Agents. The developer wants Claude to fold all of them into cleaner agent memory, but has no idea whether the result will justify the bill.

Dreams, a research preview feature, do this work: one job reads a memory store and 1 to 100 past sessions, then produces a separate, reorganized store. Cost scales roughly linearly with the number and length of the input sessions, so the recommended path is a small batch first. In Python:

```python
dream = client.beta.dreams.create(
    inputs=[
        {"type": "memory_store", "memory_store_id": store_id},
        {"type": "sessions", "session_ids": [session_a, session_b]},
    ],
    model="claude-opus-5-6",
)
```

He reviews the output store and scales up once the curation quality satisfies him. The input store is never modified, so a weak trial result can simply be discarded.